Finding a contract and reading what has been pulled out of it are both tasks Claude can perform for an in-house legal team. Searches can go by name or by structured field, and the readable material covers extracted fields, summaries and attributes. This ability comes from the connector that Chamelio lists on the Claude marketplace.